**Briefing: what Activity Metrics in Claude Code reports**

Claude Code ships with its own productivity metrics tracking, which is called Activity Metrics. Anthropic's guide "Scaling agentic coding across your organization" describes the feature in its chapter on measuring ROI (return on investment) and lists five of the insights it includes: lines of code accepted, suggestion accept rate, activity trends, spend tracking and team insights.

Two of the five concern Claude Code's output. *Lines of code accepted* tracks the actual volume of code that developers are accepting and using from Claude Code. *Suggestion accept rate* helps a team understand how well Claude Code's suggestions align with its needs.

One insight concerns adoption. *Activity trends* monitors daily active users and sessions, which lets an organization see its adoption patterns.

Cost has its own insight. *Spend tracking* presents spending at two levels, across the whole organization and per user, and it does so with daily granularity.

The last insight looks at individual people. *Team insights* displays metrics for each developer, and these include average daily spend and lines per day.

Between them, the five insights cover both the organization and the individual. A leader can view organization-wide spending in spend tracking, follow daily active users in activity trends, and turn to team insights for one developer's average daily spend and lines per day.